**Q: Does Claude Code's first-launch connectivity test go through my proxy or connect directly? And how long does it wait?**

It goes through the same proxy configuration that Claude Code uses for API requests, and each probe gets 10 seconds. The probes test `api.anthropic.com` and `platform.claude.com` before the sign-in step. When a failed probe went through a proxy, the message names the environment variable that configured that proxy, for example `HTTPS_PROXY`:

```text
Connection to api.anthropic.com timed out after 10 seconds
A proxy is configured via HTTPS_PROXY. Check that it allows connections to the host above.
```

The named variable tells you which setting to inspect. Versions before v2.1.222 behaved differently: the check used a separate proxy transport with no timeout.